Sometimes a full pass over the Activity Feed is more than you need from Anthropic's verifier for the beta Access Transparency transparency log. To verify only the signed checkpoint and show that the log grew by appending, use `axt-verify checkpoint`. To show that saved copies of events remain committed under the current checkpoint, with no feed access and no change to the state file, put them in a file and pass it to `axt-verify events FILE`.